Getting a fresh context for grading looks different by tool: Slack users begin a new thread rather than reusing the one where the diagnosis appeared, while Claude Code users open a new session from a fresh terminal in the same repo. Either way they paste a three-part prompt that begins "You are grading an on-call diagnosis you did not write," asks for a ✅/⚠️/❌/🚫 grade per `eval/replay.md`, and says to "argue for the LOWER grade where torn." These mechanics belong to the replay protocol of Anthropic's On-Call Kit.